**Too much typing, too little thinking**

Priya, a second-year MBA student, has consulting interviews coming up. Each practice case (a business problem she must analyze and answer with a recommendation) costs her an hour of copying figures into cells before any reasoning begins, and nobody checks her work afterward.

Claude can be used to practice consulting case interviews with feedback. It extracts data from case materials, builds financial models, and analyzes the user's work. Because Claude takes over the repetitive data entry and spreadsheet organization, Priya can spend her practice time on strategic thinking.

She uploads the case PDF to Claude, says she is preparing for interviews, and asks it to pull the data into a spreadsheet model. She does the analysis herself, writes a recommendation, and shares it with Claude for feedback on her numbers and logic.